**Q: I spent the afternoon building a feature with Claude Code. Should I start a clean session before typing `/ship`?**

Stay in the session where you made the change. `/ship` can commit your work, push your branch, and open a pull request, and Claude writes the commit message from that session's conversation. A fresh session wouldn't contain the conversation in which you built the feature.

Keep the audience in mind: anyone who can see the pull request can read that commit message. Once your change is finished, type `/ship` at the prompt of the same session.